User-defined and Anthropic-schema tools are both client-executed on the Claude API and follow one execution model: the response contains a `tool_use` block, the application's code runs the operation, and a `tool_result` block goes back. They differ in who authors the schema. The developer writes it for a user-defined tool, while Anthropic publishes it for an Anthropic-schema tool. The remaining category of the three, server-executed tools, works differently, because Anthropic runs the code.